A cell biologist has a microscope, a liquid handler and a robotic arm in her lab. She wonders whether an AI agent could work all three at once, and whether she could then stop supervising.

The first half of her question is addressed by the Model Hardware Standard (MHS), a shared specification for AI agents to safely operate physical devices, which Anthropic released as a research preview on Aug 27, 2026. MHS lets agents run several lab and manufacturing instruments in parallel. Microscopes, liquid handlers and robotic arms are the examples Anthropic gives, which matches her bench.

The second half gets a different answer. Anthropic cautions that "Claude's spatial and physical reasoning has limits that still require expert oversight." Parallel operation under MHS does not remove the need for an expert such as her to oversee the work. To try it, her lab would need to apply for access.